# From an error message to a place in the repository

The 400 error for an invalid thinking block may tell you what differed in a `claude-mythos-5-1` conversation. Pinning down the code responsible is a separate job, and it opens the move to an append-only integration, one that leaves earlier content untouched so blocks pass the Claude API's prefix check. Claude Code can do the search. Run this first:

```text
claude update
```

Next, inside Claude Code in the repository that holds your code, run the preserved-thinking migration command:

```text
/claude-api preserved-thinking-migration
```